**The test-once approach to prompts**

Testing once means that a developer drafts a prompt for Claude, tries it a single time and decides that it is good enough. Among the three typical options after writing a prompt, this is the one with the least checking. In a Claude API application it carries a significant risk: the prompt may break in production when users provide unexpected inputs.